**Q: We're on Claude Platform on AWS. Do I activate External Storage with the same `api.anthropic.com` bearer-token curl command my colleague uses?**

The path stays the same, but the Claude Platform on AWS example for the beta Activate External Storage method changes the host and the authentication. It targets `aws-external-anthropic.$AWS_REGION.api.aws`, signs with AWS SigV4 using your AWS credentials, and adds a session token and a workspace ID:

```bash
curl https://aws-external-anthropic.$AWS_REGION.api.aws/v1/organizations/external_storage/$EXTERNAL_STORAGE_ID/activate \
    -X POST \
    -H 'anthropic-version: 2026-10-21' \
    -H 'anthropic-beta: efs-2026-10-01' \
    --aws-sigv4 "aws:amz:$AWS_REGION:aws-external-anthropic" \
    --user "$AWS_ACCESS_KEY_ID:$AWS_SECRET_ACCESS_KEY" \
    -H "x-amz-security-token: $AWS_SESSION_TOKEN" \
    -H "anthropic-workspace-id: $ANTHROPIC_AWS_WORKSPACE_ID"
```

Mind the ID as well. On Claude Platform on AWS, storage whose `provider_config.type` is `aws` uses its bucket ARN, `arn:<partition>:s3:::<bucket_name>`, as `EXTERNAL_STORAGE_ID`.